**What would a saved NDA review skill in Claude actually do with an incoming agreement? Does it just look at the main clauses?**

Take the example skill `/nda-first-review` from the Claude Academy tutorial on Claude for legal. A skill is a saved workflow, and this one reviews an inbound NDA against the team playbook. Its first step is to read the whole agreement, schedules included, from the side of the receiving party. Then it goes through each playbook position and does three things: it quotes the clause with its section number, says whether the clause meets the position, and rates the risk. The quote and section number let you find the wording in the draft and confirm it.